A session transcript in Claude Tag is the record, stored by Anthropic, of the work done in one Slack thread, channel, or direct message. It holds the messages Claude was shown along with their senders, files attached in the conversation, and earlier versions of messages that were edited later. It also holds what Claude retrieved while working, namely Slack search results, messages it read in channels it's in, and data from connected tools, plus everything Claude said and did.